`previous_message_id` must hold a real response `id` before the result of cache diagnostics, the Claude Messages API's request comparison feature, can be interpreted alongside `usage.cache_read_input_tokens`. Even with a real `id`, three results fall outside that combined reading. A `cache_miss_reason` of `null` means the comparison is still pending, and the next turn is the one to check. A `cache_miss_reason` whose `type` is `previous_message_not_found` or `unavailable` means that no comparison was produced, so there is no verdict to set against the cache read count.